# How Claude Desktop policy reaches an SSH host

An SSH remote session in Claude Desktop runs Claude Code on a remote machine, the host, instead of on the user's own device. The host's operating system, installed packages and settings therefore shape how an organization's policy takes effect. Most of the policy that Claude Desktop applies to a local Code session carries over. When the host has Claude Code managed settings of its own, those take precedence over the Claude Desktop policy, exactly as they do for local sessions.

Several groups of settings travel to the host directly. Telemetry is covered by `disableEssentialTelemetry` and `disableNonessentialTelemetry`. Tools and permission modes are covered by `disabledBuiltinTools`, `builtinToolPolicy`, `autoModeEnabled` and `disableBypassPermissionsMode`. The two file and folder keys, `allowedWorkspaceFolders` and `blockReadsOutsideWorkingDirectories`, also arrive, and both are evaluated on the host.

Network access depends on what the host has installed. The key `allowedEgressHosts` arrives as Claude Code managed settings, and together with `allowedWorkspaceFolders` it produces a network and filesystem sandbox. That sandbox needs Claude Code's sandbox dependencies on the host. A host without them runs commands unsandboxed, unless the administrator has chosen to refuse such sessions.

For MCP servers, the work is split between the two machines. The key `managedMcpServers` reaches the host as the Claude Code managed setting that stops the session from loading servers that users define in Claude Code's own configuration there. The managed servers themselves are reached from the device.

Plugins are delivered by copying. Claude Desktop copies plugins from the organization's allowed marketplaces to the host, and it includes their `hooks` directories within the limits on plugin hooks.